`cacheCreationInputTokens` and `cacheReadInputTokens` are properties of `$message->usage` in the Anthropic PHP SDK, where `$message` is the result of `$client->messages->create(...)`. They are the values to inspect when verifying prompt cache hits on the Claude API after a request has set `cacheControl`. One covers cache creation and the other covers cache reads.

```php
echo $message->usage->cacheCreationInputTokens;
echo $message->usage->cacheReadInputTokens;
```